Kenji handles marketing operations for a chain of language schools. Whenever he wants Claude's help with campaign copy, he copies material out of the team's other tools and pastes it into the chat. He would prefer that Claude work with those tools directly, while he keeps the say over what it can reach.

Connectors are the answer in Claude Cowork's on-brand content workflow. A connector lets Claude use one of your tools, and the setup rule is one per tool: add a connector for each tool you want Claude to use. Claude is more powerful when it works directly with your systems. Permissions and access stay under Kenji's control. So he lists the tools that matter for the campaign, adds a connector for each of them, and leaves out any tool he doesn't want Claude to use.